To have AI policy commitments pulled from their real policy, and a house-style AI impact assessment (AIA) template pulled from a seed assessment, users of the ai-governance-legal plugin spend about 15 minutes on setup instead of 2. The longer interview also records an escalation matrix, vendor AI playbook positions, governance tiers, and a use-case registry with red lines. Anthropic's claude-for-legal repository defines this as the full option of the plugin's `cold-start-interview` skill.